**Which built-in Agent SDK tool does which job**

Locating files whose names match a pattern is the job of `Glob` in the Claude Agent SDK, while a regex search through content goes to `Grep`. Looking at a file uses `Read`, changing one uses `Edit`, and creating one uses `Write`. A shell command, a script or a git operation is executed through `Bash`. For information online, a web search is handled by `WebSearch`, and retrieving and parsing a page by `WebFetch`. These tools are built in for Python and TypeScript agents alike.